A developer planning a port of several hundred files wonders where the most capable AI model is worth using and where a smaller one would do.

The "Model plan" section required by the feasibility prompt of Anthropic's Claude Code Migration Kit (`prompts/00-feasibility.md`) tiers models by blast radius, meaning how far an error spreads. Rulebook authorship and amendments go to the largest available model, because this is one-time work and every error replicates into every translated file. Skeptic reviewers get the largest or mid tier, depending on gap complexity. High-volume translation implementers get the mid or small tier. Fixers get the mid tier, because, in the prompt's words, "the compiler is the real referee."

These tiers are recommendations for the developer to decide on at the feasibility gate.